**The `<streamable-http-url>/server-card` location**

`<streamable-http-url>/server-card` is the location that SEP-2127 (Final, Extensions Track, created 2026-01-21) reserves and recommends for hosting an MCP Server Card, the static document describing a remote Model Context Protocol (MCP) server. It is not mandatory, since a card can be hosted at any unreserved URI. An AI Catalog, a protocol-agnostic mechanism for identifying AI artifacts, can link to or embed multiple cards. Media types, the catalog format, and browser-oriented CORS and caching guidance are specified in `docs/discovery.md` of the `experimental-ext-server-card` repository.